A thinking block in a Claude API stream receives its signature, the encrypted record of Claude's full reasoning, in a `signature_delta` event separate from the `thinking_delta` events that carry text. The finished message needs that value attached to every thinking block. To make sure that it stays there, build the final message with the helper that the SDK provides for your language.